After wiring up PDF questions for a running-club app, a developer wants Claude to crunch a season of race results with code. The first draft copies the PDF block and keeps the file ID nested in a `source` object. That shape belongs to `document` and `image` blocks. Sending a file from the Claude Files API to the code execution tool takes a `container_upload` content block, where `file_id` sits at the top level, directly beside `type`:

```json
{
  "type": "container_upload",
  "file_id": "file_011CNha8iCJcU1wXNR6q4V8w"
}
```

For comparison, this is the nested form that a `document` block uses:

```json
{
  "type": "document",
  "source": {
    "type": "file",
    "file_id": "file_011CNha8iCJcU1wXNR6q4V8w"
  }
}
```

The `file_id` value is the `id` that the Files API returned when the results file was uploaded. The developer removes the `source` wrapper, changes `type` to `container_upload`, and places the block in the user message of the Messages API request.